Because her florist-delivery agent stores no password for the dispatch MCP server, a developer assumes its runs leave nothing behind either. She has skipped writing any cleanup job for finished sessions.

The agent uses a workload authorization grant (WAG), the beta feature of Claude Managed Agents on the Claude API that lets an agent call an MCP server as itself. Having no secret to store says nothing about session data. A Managed Agents session is a stateful resource, and its transcript persists until she deletes it.

Workload authorization grants are not eligible for zero data retention (ZDR). One exception exists: self-hosted Managed Agents under Legacy ZDR. Outside that case, the record of each dispatch run stays in place, so if she wants old transcripts gone, her tidy-up routine has to delete them explicitly.